Two tests separate a browser driver's work from everything else in a Claude response: the block must be a tool call, and it must name the driver's toolset. A Python application that runs the beta browser toolset of the Anthropic SDK in its own loop applies both in one comprehension, then leaves the loop with `break` if nothing passed.

```python
calls = [block for block in response.content if block.type == "tool_use" and block.toolset_name == browser.toolset_name]
if not calls:
    break
```

The value compared on the driver side is `browser.toolset_name`.